**Why some requests can't be reviewed later**

For your team to review a request to an Enterprise Frontier Safeguards workspace (beta, Claude Platform) after the fact, the request needs a Transcript, which is a record your team can read. Requests go without one if a particular feature was off at the time they were sent. Confirm that the feature is enabled ahead of the first request and leave it enabled from then on. That feature is the Compliance API.